Everything in a climbing gym's support prompt, from day-pass prices to sample chats to staff rules, has been wrapped in the same tag. A reviewer asks whether each kind of content should be marked the same way.

The Python prompt in Anthropic's customer support agent guide for Claude marks three kinds of content in three ways. Company and product knowledge, such as `STATIC_CAR_INSURANCE` and `STATIC_ELECTRIC_CAR_INSURANCE`, is the only content enclosed in `<static_context>...</static_context>`. Sample dialogues in `EXAMPLES` get numbered `<example N>` tags. `ADDITIONAL_GUARDRAILS`, the dos and don'ts, has no tags and is a numbered list after an introductory sentence.

```python
STATIC_PASSES = """
<static_context>
Day passes include bouldering and top-rope walls.
</static_context>
"""

EXAMPLES = """
<example 1>
H: What does a day pass include?

A: Bouldering and top-rope walls. Would you like more details?
</example 1>
"""

ADDITIONAL_GUARDRAILS = """Please adhere to the following guardrails:
1. Only provide information about passes listed in our offerings.
"""
```

To follow that layout, the gym keeps `<static_context>` around its facts alone.